A plugin can arrive in Claude Code through account sync after you add it on claude.ai. The catalog it was added from in that case is not one of Anthropic's Claude Code marketplaces, the repository-defined catalogs like `claude-plugins-official`. It is a separate catalog that lives on claude.ai, known as Anthropic's directory.